**`/memories/{memory_id}` and `/memories`: item path and collection path**

`/v1/memory_stores/{memory_store_id}/memories/{memory_id}` identifies a single memory in a Claude Managed Agents memory store (beta) by its ID. A `GET` to that path responds with the latest version of the memory, full content included. A `POST` to it updates the memory. Dropping the final segment gives the collection path, `/v1/memory_stores/{memory_store_id}/memories`, where a `POST` creates a new memory. These calls use the `agent-memory-2026-07-22` beta header, except on Amazon Bedrock, where memory store requests use `managed-agents-2026-04-01`.